**Q: I can't open the Cloud environments admin page on claude.ai. How can I tell whether my Claude Code self-hosted runner actually connected?**

A: Read the runner's log in your terminal. Once `claude self-hosted-runner` has registered with its environment, it logs this line:

```
Registered: runner_id=<runner-id>
```

After that it begins polling for work, meaning it checks for queued sessions to take. That line gives you the same signal an admin gets by watching the environment's status turn **Healthy** on the **Cloud environments** page, so you can confirm registration with no admin access at all. Self-hosted environments, which run Claude Code cloud sessions on your organization's infrastructure, are in public beta on Team and Enterprise plans.